**Requiring approval for every call to a built-in tool**

An administrator who wants a built-in tool approved each time it is called in a Code session of Claude Desktop on 3P (third-party) gives that tool the value `"ask"`. The key that holds this setting is `builtinToolPolicy`. How a rule reaches the session depends on its form: a rule scoped to arguments, like `Bash(curl *)`, is delivered as managed policy and is not among the settings handed straight to the Claude Code process.